**Case guide: what `clean_gone` does in each situation**

The commit-commands plugin in anthropics/claude-plugins-official has a command named `clean_gone` that Claude follows to delete [gone] branches, which are branches that still exist locally after being deleted on the remote. Its script looks up each branch's worktree path with this line:

```bash
worktree=$(git worktree list | grep "\\[$branch\\]" | awk '{print $1}')
```

What happens depends on whether any [gone] branches exist and on what that lookup finds.

**No branch is marked [gone].** Nothing is removed, and Claude reports that no cleanup was needed.

**The lookup returns nothing for a [gone] branch.** The script prints "Processing branch", skips worktree removal, prints "Deleting branch", and runs `git branch -D "$branch"`.

**The lookup returns a path that is not the repository's top level.** The command states that a branch carrying a '+' prefix in `git branch -v` output has an associated worktree, which has to be removed before the branch is deleted. The script therefore prints "Removing worktree", runs `git worktree remove --force "$worktree"`, and only afterward runs `git branch -D "$branch"`.

**The lookup returns the repository's top level.** The script compares the path with the output of `git rev-parse --show-toplevel`. When the two match, it does not run the worktree removal, and it moves on to the "Deleting branch" message and the `git branch -D "$branch"` line.

In every case with a [gone] branch, the worktree check comes first and the branch deletion command comes last. When the loop finishes, Claude's job is to tell the user which worktrees and branches were removed.